A logistics firm's platform engineer, Tomás, scripts access to a shipment-tracking service for several teams. The same request succeeds for most teams, but one keeps failing with HTTP 400, even after he checks the token and hostname twice.

He is calling the beta Claude Tag endpoint Create Bundle Credential (`POST /v1/organizations/claude_tag/bundles/{bundle_id}/credentials`). It stores a secret on a Bundle, and Claude Tag adds that secret to the requests that sessions using the Bundle send to the service. In the failing response, `error.details.error_code` reads `bundle_attachment_not_supported`. That code means the Bundle has an attachment that this API does not support editing. The request body is not the cause. A Bundle in that state can be changed only in claude.ai, so Tomás takes it out of the script's list and makes the change in claude.ai.